**Hi! First time building a reviewer agent. What should it be given, and how does it report back so I can see why it decided?**

Anthropic's Python orchestration mode example for the Claude API hands each verifier the original subtask and the result to check. The prompt is adversarial: try to refute the result, re-derive its claims with bash instead of trusting them, look for contradicting evidence, and default to refuted if uncertain. The verifier answers through the `report_findings` tool with a summary of `refuted: <why>` or `confirmed: <why>`, citing the file:line or command output that decided it. That citation shows you the basis for the verdict.

Be careful with bash here: the example runs model-written commands directly on your machine with no sandbox, several agents in parallel. Add sandboxing before going beyond local experimentation.